A nightly Python job sorts survey answers into typed records with `client.messages.parse()` and structured outputs. It has no error handling around the call, and since moving to Claude Sonnet 5.6 a single exception can end the whole run.

The first step is to move to the latest version of the SDK. After that, two kinds of failure need handling. In the Python and TypeScript SDKs, `client.messages.parse()` can raise a JSON error, so the job should catch it and keep processing the remaining answers. Separately, the Claude API can return 429 and 529 errors when it compiles a JSON output schema, and those requests should be retried.

With both handlers in place, the job also checks the stop reason on each Claude Sonnet 5.6 response and accepts a record only at `end_turn`.